The three Claude 4.5 models below have thinking off by default on the Claude API and support only manual extended thinking, the legacy mechanism set with `thinking: {"type": "enabled", "budget_tokens": N}`. Two of them have availability limits.

- Claude Opus 4.5 (`claude-opus-4-5-20251101`) is deprecated on Anthropic-operated platforms.
- Claude Sonnet 4.5 is retired, except on Amazon Bedrock (`bedrock-runtime`).
- Claude Haiku 4.5 has the ID `claude-haiku-4-5-20251001`.

```json
{
  "model": "claude-haiku-4-5-20251001",
  "max_tokens": 16000,
  "thinking": {"type": "enabled", "budget_tokens": 10000},
  "messages": [{"role": "user", "content": "Check this proof step by step."}]
}
```